**If the SQL from Claude runs, is it correct?**

*My test for our question-to-SQL tool is simple: no database error means pass. That covers it, right?*

No, a clean execution proves less than that. The Claude Cookbook guide "Text to SQL with Claude" (September 23, 2024) warns that evaluating Text to SQL systems, which turn natural language questions into SQL, isn't always straightforward. A query can be written correctly and still give the wrong answer. Another query can work without being the best way to get the result. Difficulty also varies widely, since some queries are simple and easy to generate while others are very complex. For these reasons the guide's own evaluation uses tests of varying difficulty, treats valid syntax as a basic requirement, and also checks whether the SQL captures the question's intent and returns the expected data.